The `checkout` hook replaces the built-in clone on a Claude Code self-hosted runner (public beta on Team and Enterprise plans). It counts as failed when it exits 0 without leaving a usable checkout, or exits with a non-zero status other than `108`, the code for refusing a session. For a repository the session pushes results to, the runner fails the session, and on a non-zero exit it shows the user the tail of the script's stderr. Write the reason to stderr last, as one short line, then exit non-zero. Never print secrets to stderr, and remove `set -x` before deploying.